**Q: My BindCraft designs score well in AlphaFold2-multimer. In binder-gauntlet, that counts as independent confirmation, doesn't it?**

It doesn't. The binder-gauntlet step catalogue in Anthropic's life-sciences repository warns that when a generator optimises each design against a structure predictor, that predictor becomes part of your objective. BindCraft does this with AlphaFold2-multimer, so that predictor should not be counted as an independent check on BindCraft's designs.

The catalogue names two more such pairings: the ESM cookbook recipe with ESMFold2, and mosaic with Boltz-2. In each case, the advice is to hold back a different predictor for step 6, the final pass over the selected designs with a predictor that was not used during screening.